The identity team at a robotics startup has finished configuring its authorization server and is writing a handoff note to the colleague who operates the self-hosted Claude Managed Agents deployment. The draft holds only a hostname.

To use workload authorization grants, the JWTs that the deployment signs and trades for access tokens, the operator needs more. The authorization server's administrator supplies the exact issuer URL, the token endpoint, the scope names, and the client ID if a client was registered.

The note also needs a disclosure about network trust. The administrator says whether any service on those ports, or on the MCP server's, trusts the deployment's network. An admin API is one example. If the startup's identity server exposes an admin API on the token endpoint's port and trusts callers from the deployment's network, the note has to say so.